`assertion` and `reuse` form the body that an `oauth_exchange` callback returns, with status `200`, to a self-hosted Claude Managed Agents server:

```json
{ "assertion": "<signed JWT>", "reuse": "session" }
```

`reuse` controls which sessions can use the resulting model gateway token. The default, `session`, limits it to the session in the request, which fits a token that names one user. `deployment` shares the token among sessions, so return it only when the token names your organization and no person.